# Forum answer: "We want customers on our members-only Claude sign-in app"

**Question.** Our OAuth app for Sign in with Claude is limited to our Claude Console organization. How do we let customers in?

**Answer.** Warn your members first: opening the app can stop them from signing in until Anthropic approves it. The service is also in beta.

Go to the **Settings** tab and see what **Who can link** offers.

If **Any Claude user** is available, Anthropic has already approved the app. You can select it, provided the homepage is on a proven domain.

If the option is **Test users only**, the app hasn't been approved. Proceed like this:

1. Put up to 10 members under **Test users** before saving. Choose the people who most need access during the wait.
2. Sign in as one of them. You want the app's name on Claude's approval page and an `id_token` in the token response.
3. Look at the homepage. It has to be set and on a domain of your own, which rules out a hosting service's shared domain. Unless your organization proved that domain earlier, make sure someone can change its DNS records.
4. Click **Submit for review** on the app's page. The dialog box may show **Prove your domain**, then **Include your connectors** for submitting connectors along with the app's review, and a checkbox to accept terms.
5. Click **Submit for review** in the dialog box to send it.

Approval after publishing is what lets any Claude user sign in.